**Q: My `headersHelper` script works fine in my own terminal, yet Claude Code says the MCP server rejected its Authorization header. How do I debug this?**

Your shell may not match the conditions under which Claude Code runs the helper, so reproduce them. Run the command by hand:

* from the directory in which Claude Code runs it
* with the environment variables that Claude Code sets for the helper
* without the credential variables that Claude Code removes when the server comes from a project `.mcp.json`, a plugin, or a project agent file

Under those conditions, confirm that the script prints an `Authorization` value the server's endpoint accepts. Once the helper or its credential source is corrected, pick the server in `/mcp` and choose **Reconnect**.